The owner of a small commercial cleaning company asks Claude for an introduction to an office manager and gets back a very brief draft. He wants to know why it is so short and why it mentions nothing about her company.

In Anthropic's Small Business plugin, the outreach-composer skill has a reference file, the Slop Test, that supplies a sample note for this moment. It applies when a draft has no hook, that is, no signal, connection or specific fact to open with. Claude is to tell the owner that the message is cold, and the sample wording reads:

```
No specific trigger on this one, so it's a straight cold intro. Shorter on
purpose — there's nothing to reference and pretending otherwise is worse.
```

The note explains that the brevity is deliberate and gives the reason for it.